**Quick one: curl command to archive a Claude environment with my Anthropic API key?**

With the environment's ID in `ENVIRONMENT_ID` and your key in `ANTHROPIC_API_KEY`, run:

```bash
curl https://api.anthropic.com/v1/environments/$ENVIRONMENT_ID/archive \
    -X POST \
    -H 'Content-Length: 0' \
    -H 'anthropic-version: 2026-10-21' \
    -H 'anthropic-beta: managed-agents-2026-04-01' \
    -H "Authorization: Bearer $ANTHROPIC_API_KEY"
```

This hits the Claude API's beta Archive Environment endpoint on api.anthropic.com. The request is a POST with no body, which the `Content-Length: 0` header states. The key travels as a Bearer token in the `Authorization` header, and `anthropic-beta: managed-agents-2026-04-01` is the beta header used for this call. A 200 response returns the `BetaEnvironment` object. After archiving, that environment cannot be used to create new sessions.